**Q: What should I monitor on a multi-host MCP tunnel (Claude Enterprise, Docker Compose) so certificates don't bite us months from now? Setup issued ours.**

Alert on the certificate expiry date of each host separately. With a setup-issued server certificate, renewal happens only on the first host, the one you set up first, about every 60 days. Added hosts hold a copy of `data/tls.crt` and `data/tls.key`, and you have to copy each new certificate to them.

A healthy date on the first host therefore says nothing about the others. When a copy expires, requests fail. Don't solve it by scheduling renewal on an added host; copy the files after each renewal, one added host at a time.